An aquarium's feeding-schedule agent stops working the morning after a DNS record for the tank-sensor tool server was changed. The developer wants to know which log message would confirm that the name now points somewhere the relay won't go.

With MCP tunnels on Claude Platform (research preview), the place to look is the proxy's log. When an upstream MCP server's hostname resolves outside the default RFC1918 private ranges (`10.0.0.0/8`, `172.16.0.0/12`, `192.168.0.0/16`), the proxy writes:

```
IP validation failed: <ip> is not a private address
```

This check is the proxy's server-side request forgery (SSRF) protection at work. If the logged address is legitimate, add the narrowest CIDR that covers it to `upstream.allowed_ips`. Include the private ranges that other upstream servers use as well, since the setting replaces the default list.